# Why a session is an output problem, not a resource problem

The Anthropic Terraform provider (`anthropics/anthropic`) manages Managed Agents objects such as agents, deployments and vault credentials. Sessions are outside that set. No resource block creates one, so Terraform's part is to publish the values that a session request needs, and the SDK's method for creating a session does the rest.

## What the request contains

| Value | Status |
|---|---|
| The agent's `id` | Required |
| `environment_id` | Required |
| The agent's `version` | Optional |
| `vault_ids` | Optional |
| Memory stores to mount, given as `resources` | Optional |

The two required values always belong among the configuration's outputs. The optional three join them whenever the session uses them.

## One output or several

A configuration can expose each value separately and let application code assemble the request. It can also build the entire request body as a single output. The `managed-agents/coding-agent` example in the `anthropics/terraform-provider-anthropic` repository takes the second approach and names that output `session_request`. This command prints it:

```bash
terraform output -raw session_request
```

The printed text is a body that can be passed to the SDK's method for creating a session. The name `session_request` comes from that example, so the command works in a configuration that defines an output with that name.

## Recurring sessions

When sessions have to start on a schedule, the outputs route is replaced by a scheduled deployment, which is the feature intended for that need.